A Claude Code logout that stops partway has to be completed by hand. The first task is to delete the credentials file or empty it, following the wording on screen. The second task, revoking the login, applies only when a link is provided in the same message. The error that leads to these steps is `Couldn't finish logging out.`